**I sent a fresh HTTP request with my tool results, and the very first advisor call came back `max_uses_exceeded`. Shouldn't the counter reset per request?**

It counts per turn, and one turn may cover multiple requests. With the Claude Messages API advisor tool (beta, header `advisor-tool-2026-03-01`), `max_uses` limits how often the executor model consults the advisor model. A request belongs to the turn already in progress in two cases: it resumes after `pause_turn`, or its final message holds nothing but `tool_result` blocks.

Yours is the second case, so the consultations made in that turn's earlier requests were already counted. With `max_uses` set to 2 and both calls spent before your tools ran, the next one returns the error. The exception is resuming with a resumption token (Resumable Messages, beta), where the cap is per request.